**Q: I figured the legal-builder-hub's disable command could switch off any skill I have, including the ones in the first-party legal plugins. Can it?**

It cannot be used that way. The `disable` skill in the legal-builder-hub plugin of Anthropic's claude-for-legal repository limits its scope with two safety rules. First, it tells Claude to disable only community skills that were installed through this hub. To verify that, Claude is told to consult the install log and the installed table in `CLAUDE.md`, which is the same check that uninstall uses. Second, it tells Claude never to disable a first-party plugin's skill, which the rule calls "Off-limits." A community skill that reached your setup by some route other than the hub also falls outside what `/disable` is allowed to touch.